`.claude/commands/` is a legacy format in Claude Code, according to a note in the command-development skill of Anthropic's plugin-dev plugin. The note directs authors of new skills to the `.claude/skills/<name>/SKILL.md` directory format and points to the `skill-development` skill for details of that preferred format. Legacy status does not change loading: the two formats are loaded identically, and file layout is the only thing that differs between them.